An agency charges its clients by usage, and Declan, who maintains the invoicing job, notices that the reasoning counter in the team's chat interface never matches the usage figures. A colleague suggests invoicing from the counter because it is already there.

That counter sums `estimated_tokens` from `thinking_delta` stream events of the Claude Messages API, a field that comes with the `thinking-token-count-2026-05-13` beta. It is imprecise on purpose. Every value is a non-negative multiple of a fixed quantum, and the API rate-limits how often counts are sent. The result is a lossy hint for display and is not a billable count.

For invoices, Declan should read `usage.output_tokens`, which remains the authoritative figure. In a stream, the `usage` object on `message_delta` events reports `output_tokens` as a cumulative number.